Compaction on demand and compaction at a token threshold are the two server-side kinds of compaction on the Claude API. Each replaces older conversation turns with a summary written by Claude. Both kinds are in beta, and they do not share a beta header: each has its own. Of the two, compaction on demand covers more common use cases, and it is the one to use wherever it is available.